Thirty-one lines of on/off switches fill the request template of a language-learning site's lesson checker, one for every web action Claude could take. The automation behind it can read script errors but can't press and hold a mouse button or a key, so only four lines actually matter.

In the browser use tool (`browser_toolset_20260801`, called with `claude-sonnet-5` on the Messages API), `configs` needs only the member tools being changed. Every omitted member keeps its default: enabled for the 27 standard members, disabled for the four optional ones. The template shrinks to one member turned on and three withheld:

```json
{
  "type": "browser_toolset_20260801",
  "configs": {
    "read_console": { "enabled": true },
    "left_mouse_down": { "enabled": false },
    "left_mouse_up": { "enabled": false },
    "hold_key": { "enabled": false }
  }
}
```

The application's executor, the code that runs Claude's calls, still returns an error result if a withheld member is called.